The `betas` and `thinking` arguments of `client.beta.messages.create` enable progress updates (Claude's notes between tool calls, display setting in beta) in the Anthropic Python SDK. The `system` prompt asks for a note ahead of each call.

```python
client = anthropic.Anthropic()

response = client.beta.messages.create(
    model="claude-opus-5-5",
    max_tokens=16000,
    thinking={"type": "adaptive", "display": "updates"},
    betas=["thinking-display-updates-2026-08-18"],
    system="Before each tool call, say what you found and what comes next.",
    tools=[
        {
            "name": "read_file",
            "description": "Read a file in the repository.",
            "input_schema": {
                "type": "object",
                "properties": {"path": {"type": "string"}},
                "required": ["path"],
            },
        }
    ],
    messages=[
        {"role": "user", "content": "Logins fail after an hour. Find out why."}
    ],
)
```

`claude-opus-5-5` can still skip an update or write a short remark as text.